The `media-erasure` IAM role has a narrow job in Enterprise Frontier Safeguards (beta) customer-owned storage on Amazon S3, the feature that keeps Sealed Safety Data in a bucket in your own cloud account. Through it, Anthropic lists the `media/` prefix and permanently deletes object versions under that prefix, and does nothing else. Of the seven roles in the setup, it is the one that can do nothing with the bucket's KMS key.